A teacher may worry that students lean on AI for thinking they ought to do on their own. In Claude Academy's AI Fluency for K-12 Educators course, that worry is labeled dependency. If the fear is that AI pushes out collaboration, relationship-building or human interaction, the course's word is de-socialization. When the concern is AI strengthening stereotypes, narrow perspectives or inequities that already exist, it is called bias. All three appear in the ethics lesson's list of tensions.